**Four pitfalls when adopting Claude Models on Google Cloud (Anthropic managed)**

This offering is the Anthropic-operated Claude API reached through a Google Cloud project, and its SDK clients are in beta. The mistakes below are each easy to avoid once named.

**1. Decorating the model ID.** The platform takes the Claude API's IDs unchanged, such as `claude-sonnet-5-6` and `claude-opus-5-6`. A prefix does not belong there, and neither does an `@` date separator.

**2. Mixing Go module paths.** The Go SDK has a `/v2` path and a bare path, and a project that combines them doesn't compile. A project still on the bare path can stay there, provided it has v1.83.0 or later:

```
go get github.com/anthropics/anthropic-sdk-go
```

```go
import "github.com/anthropics/anthropic-sdk-go/googlecloud"
```

Every other import of the SDK in that project must use the bare path as well.

**3. Adding one Java artifact, or two at different versions.** Java needs both `com.anthropic:anthropic-java` and `com.anthropic:anthropic-java-google-cloud`, at the same latest version. The platform is then selected by handing the builder a backend, `GoogleCloudBackend` from `com.anthropic.googlecloud.backends`:

```java
AnthropicOkHttpClient.builder().backend(GoogleCloudBackend.fromEnv()).build()
```

**4. Treating an SDK upgrade as invisible.** Using the latest release is correct, but the newest major versions send API version `2026-10-21`. Some requests that older code sends are rejected under that version, so an upgrade may call for changes to the requests themselves.